**Upload to the Plugins API timed out. What now?**

My deploy script posted a plugin upload through the Claude Platform Plugins API and the connection dropped before a response came back. Do I just rerun it?

**Answer:** First find out what the original attempt stored. That check is needed after a `5xx`, after a lost response like yours, and after an error that might follow your own retry. No Plugins API endpoint accepts an `Idempotency-Key`, so a blind repeat can store the same files twice, and a single version cannot be deleted.

The method depends on the endpoint. For Create a plugin, resending the create is itself the check, because a marketplace normally holds one plugin per name. For Create a version, list the plugin's versions and look for one that your upload made.